Reproducible, demonstrably exploitable bugs can still be counted as false positives. On one large project, 40% of findings were, because the developers who owned the code judged them to fall outside the project's threat model even though working proofs of concept existed. A CISO from a different team described the model as having "good context of the code, but not good context of us." Both accounts appear in Anthropic's May 2026 guide to working with Claude Opus, "Using LLMs to secure source code".